# Pre-launch checklist: `"between_tools"` thinking on Claude Sonnet 5.5

On Claude Sonnet 5.5 the thinking type `"between_tools"` takes the place of `"disabled"`. Work through these items before shipping a harness that uses it and replays `thinking` blocks through the Claude API.

- [ ] **No request pairs `"between_tools"` with `block_binding`.** The combination is a 400. As a result, `drop_block` does not exist in this mode.
- [ ] **The team knows the baseline.** Claude Sonnet 5.5 runs the prefix check, which verifies that the conversation before a block is unchanged. On 2026-09-29 an edited history gave a 400 with `prefix_mismatch_behavior` at `"error"`, a `prefix_binding_mismatch` drop at `"drop_block"`, and a `thinking_mismatch_allowed` entry with the field unset. Claude Opus 5.5 showed the same three results on 2026-09-23.
- [ ] **One edit policy is chosen.** Either the history is append-only, or the harness strips thinking blocks from the edited turn onward. If turn 4 of 9 is rewritten, blocks in turns 4 through 9 are removed before sending.
- [ ] **The beta header is sent on its own.** On a `"between_tools"` request that returns no error, the header alone still lists failing blocks as `thinking_mismatch_allowed`, which exposes edits that the policy missed.
- [ ] **Fallback losses are expected.** A server-side fallback to Claude Sonnet 5 is a downgrade for preserved thinking. Claude Sonnet 5 cannot read Claude Sonnet 5.5's blocks, so they are dropped as `model_binding_mismatch`. Such a request returns 200 in `"error"` mode and in `"drop_block"` mode alike, so status-code alarms will not fire.